Imagine sending two events to a busy Claude Managed Agents session: a `user.message` and a `user.custom_tool_result`. The message may come back with a `null` timestamp, which means earlier events are still ahead of it in the queue. The tool result comes back with its timestamp set, because it is processed on receipt, as are `user.define_outcome` and `user.tool_result`. The timestamp in question records when processing finished, uses ISO 8601 format, and is named `processed_at`.